# Troubleshooting: missing or broken content on a locked-down eval page

These entries apply to HTML pages that a developer generates alongside `report.html` in the `claude-api` skill's eval and hillclimb workflow. Such pages are meant to be local and inert, and they carry this policy in a `Content-Security-Policy` meta tag:

```
default-src 'none'; script-src 'unsafe-inline'; style-src 'unsafe-inline'; img-src data:
```

**A chart library, web font or picture fails to appear.**
The policy is working as intended. The page may fetch nothing from the network, which rules out CDN scripts, fonts and images. Keep the policy, remove the remote dependency, and inline each image as a `data:` URI. The page will then work from `file://`, with eval data remaining on the machine.

**The embedded JSON breaks when a case contains markup.**
Check how the `<script>` block was written. Every `<` in the JSON must be emitted as `\u003c`. Display the values through `textContent`; `innerHTML` is never used for them.

**A preview of model-written HTML seems restricted.**
Do not add `allow-` flags to loosen it. Model-written HTML belongs only in an `<iframe>` whose `sandbox` attribute has no such flags, with the markup attribute-escaped inside `srcdoc`:

```html
<iframe sandbox srcdoc="&lt;h1&gt;Invoice&lt;/h1&gt;"></iframe>
```

Model-written SVG has a different rule: it appears only as an `<img>`.

**An artifact named by a `ref` has no link.**
The build script is right to skip it if the path fails the check for paths taken from data. A path from an id or a `ref` is read, inlined or linked only when it is a regular file resolving inside the flow directory (for an inputs review page, inside the directory the inputs came from). Symlinks, `..`, absolute paths and URLs are all refused.